Marcus, a nurse educator, uses Claude through his health system's Claude Enterprise plan. The Primary Owner has activated HIPAA compliance and accepted Anthropic's Business Associate Agreement (BAA). Marcus types questions, sometimes speaks them aloud, asks Claude to look things up online or investigate a topic, and has it produce spreadsheets. He wonders which of these habits the agreement includes.

All of them map to core chat features of Claude Enterprise. Chat, Voice, Web search and Research are eligible under the BAA. File creation & code execution, which fits the spreadsheets, is eligible with an exclusion: network access and external sites are left out. Marcus can build files within the agreement so long as that work does not reach the network or outside sites. A standard Claude Enterprise plan has no BAA coverage until a Primary Owner takes those activation steps.